**Q: I've always left failed options in the weighted matrix with a low mark so everything sits in one place. Why does the Claude for Manufacturing trade study skill object to that?**

The failed option can still come out on top. The decision-memo reference of the trade-study-report skill calls mixing disqualified options with scored ones a common error that fails in a specific, dangerous way. A weighted total adds up performance across all criteria, so an option that violates a hard requirement can win if it scores well enough on everything else. A reviewer skimming the ranking then sees a winner rather than a design that legally cannot ship. For that reason the skill keeps disqualified options out of the ranking entirely and reports them in a separate constraint compliance summary.